Cloud sessions received two changes in the Claude Code 2.1.283 release. Adding a repository to a running cloud session was improved: a private repository that your GitHub account can read but not push to attaches for reading. New routine schedules were changed to default to a few minutes past the hour, with a note that routines set exactly on the hour can start several minutes late.